**If tool use works on Bedrock, web search must work too, right? It's just another tool.**

No. Amazon Bedrock's `bedrock-runtime` endpoint (the `InvokeModel` and `Converse` APIs) supports tool use for Claude, but that support stops short of the server-side tools. Web search, web fetch, code execution and advisor all belong to that group, and none of the four is available on the endpoint.

Among the tools that Claude can use there are the Bash tool, the Computer use tool, the Memory tool and the Text editor tool. A design built on those four fits `bedrock-runtime`. A design that expects Claude to look things up with web search or web fetch, or to run code with the code execution tool, does not.